`CLAUDE_CODE_GATEWAY_MODEL_DISCOVERY_TIMEOUT_MS` is a Claude Code environment variable for setups that use an LLM gateway. Version 2.1.269, released on September 11, 2026, added it to extend the timeout on model discovery, which goes through the gateway's `/v1/models` endpoint. The default for that discovery timeout was given as 3 seconds.